A team running a customer support chatbot on the Claude API has a dashboard showing almost no failed calls, yet users keep reporting blank replies. The likely cause is classifier refusals. Safety classifiers check requests and responses, and when one declines, the Messages API returns HTTP 200 with `stop_reason` set to `refusal`. Error rates leave these responses out, so they need a count of their own.

The team should keep two logs. One records each refusal. The other records each response served by a fallback model, meaning the second model that a refused request is sent to. An alert belongs on the gap between the two counts. In the Python SDK, the first log hangs on this check:

```python
if response.stop_reason == "refusal":
    details = response.stop_details
    explanation = details.explanation if details else None
    print(explanation or "This request was declined.")
```